**The Files API is on, but files aren't reaching the sandbox**

When attached files don't show up in a sandbox of self-hosted Claude Managed Agents, look at how the sandboxes run. Turning on the Files API, which is in preview, is enough on Docker Compose. Kubernetes needs more, since copying there has its own switch. With workers that you launch yourself, data has to travel in and out by some other means. The capability in question is the server's copying of files in and out of sandboxes.